A primary care physician writes "depression" in a visit assessment with no further detail. The cheat sheet taped beside his monitor, printed years ago, lists F32.9, and he wants to know whether that entry still holds.

According to the `icd10-cm-skill` in Anthropic's Claude for Healthcare plugin (GitHub repository `anthropics/healthcare`), it does not. The skill, which guides Claude in extracting billable ICD-10-CM diagnosis codes from clinical notes, states that "depression, unspecified" has been F32.A, not F32.9, since 2022.

The skill offers this change as its example of how memory of common codes goes stale, since code sets change every October. Its remedy is to have Claude look up each diagnosis, familiar ones included, through the plugin's bundled ICD-10 Codes connector, a set of lookup tools that the skill says holds the current code set and should be trusted over recall.